A developer who wants Claude's help putting the Bitmovin Web Player SDK into a React, Next.js or Vue project has a marketplace plugin built for that job. Besides framework patterns, it addresses installing the SDK, DRM (digital rights management), ads, analytics, subtitles and the pitfalls people commonly hit, for v8 as well as Player Web X. On claude.com's plugin marketplace it is listed under the name Bitmovin.